A "quick / thorough" slider in a contract-drafting tool changes how hard Claude works on each message. Since the slider shipped, the developer has watched savings from prompt caching become erratic, although the template library at the top of every request never changes.

The cause is that the Claude API treats the thinking settings and the effort level as part of the prompt. Altering them alters what's cached, just as editing text would. The exact damage differs by setting and model, so the safe planning assumption is that any change to the thinking type, the thinking budget or the top-level effort invalidates the whole cache.

The slider has cache-friendly alternatives. Appending per-message effort, or adding guidance to the latest user message, keeps the cache for tools, system prompt and messages alike.